**Different Claude behavior for each team in Slack, without clicking through admin screens**

*Q: Our support, sales and engineering channels all want Claude to act differently. Am I stuck editing them one at a time in claude.ai?*

No. The Claude Tag API, a beta for Claude Enterprise organizations only, changes Claude Tag settings programmatically. Those settings decide two things: whether Claude is on in Slack, and how it behaves once it is, such as which instructions it follows and which model it uses. You can apply them to a single Slack channel or to a whole Slack workspace. A script can therefore give support one set of instructions and engineering another, with no need to open each channel in claude.ai.